Factual correctness and conciseness apply together to a legal summary written by Claude. Factual correctness means that the facts, legal concepts, and key points in the document are represented accurately. Conciseness means that the document is condensed to its essential points, with the condition that important details are not lost along the way. A good summary satisfies both criteria.